An internal helpdesk tool sits on a Kubernetes cluster with many unrelated workloads. Its operator wrote a network rule that lets only the load balancer and a few pods reach the agent server's API. She wants that rule to survive when she adds the outbound proxy.

In self-hosted Claude Managed Agents, turning on the egress gateway (`cma-egress`) adds a policy that admits every source on port 8400, the API's port. To keep her limit, she adds this setting to `cma-server-values.yaml`:

```yaml
egressGateway:
  ownAPIPortPolicy: true
```

Her policies must then allow these sources on port 8400:

- Clients or the load balancer
- Sandboxes and the dispatcher in the `cma` namespace
- Pods labeled `anthropic.com/role: environment` in the `cma-server` namespace

Metrics change too. With this setting, she allows any Prometheus scraper on port 9464 in her own policies, and does not set `server.telemetry.prometheus.scraper.namespace`.